# Planning memo: leaving Amazon Bedrock and changing Claude model in the same move

**Situation.** Stored conversations on Amazon Bedrock contain thinking blocks (reasoning from earlier turns) by Claude Fable 5.1, Claude Opus 5.5 and Claude Sonnet 5.5. They will continue on the Claude API under Claude Opus 5.6, Claude Opus 5.5 or Claude Sonnet 5.6. Preserved thinking raises two independent questions.

**Question 1: can the new model read the old one?** Model switches behave the same on every platform, so only the pair matters, and each of the three authors is checked separately.

| Author | Opus 5.6 | Opus 5.5 | Sonnet 5.6 |
| --- | --- | --- | --- |
| Fable 5.1 | No | No | No |
| Opus 5.5 | Yes | Yes | Yes |
| Sonnet 5.5 | Yes | Yes | Yes |

All three candidates also read Opus 5 and Haiku 5.5. Opus 5.6 adds itself, Sonnet 5.6, Fable 5.2 and Mythos 5.2, but not Fable or Mythos 5.1 or 5. Sonnet 5.6 adds only itself. Opus 5.5 and Sonnet 5.6 read no Opus 5.6, Fable or Mythos blocks, and Opus 5.5 can't read Sonnet 5.6.

**Question 2: does the account match?** Sonnet 5.5 is among the models whose blocks work only in the producing account or a linked one; elsewhere the API drops them unbilled, without failing the request. On Amazon Bedrock the account is the AWS account. On the Claude API it is the organization, as it is on Claude Platform on AWS, Microsoft Foundry and Claude Models on Google Cloud (Anthropic managed). On Claude Models on Google Cloud (Google managed) it is the Google Cloud project.

**Decision.** Send the full history in every case, and expect Sonnet 5.5 blocks to be used only if both questions pass.